Four categories of local rules are to be researched for every hire when Claude reviews an offer letter: pay transparency, ban-the-box restrictions on criminal-history questions, salary-history limits, and notices required at offer or onboarding. Primary sources must be cited for these rules and their currency verified, and the jurisdiction table in `~/.claude/plugins/config/claude-for-legal/employment-legal/CLAUDE.md` is checked as well. This is Step 4 of the hiring-review skill, part of the employment-legal plugin that Anthropic publishes in the anthropics/claude-for-legal repository on GitHub.